Reviewing a shared server's process list, sysadmin Ana finds Claude processes from colleagues who finished work days ago. She asks what makes them go away.

These are idle Claude Code engines from Claude Desktop SSH remote sessions. Each stays on the host, keeping any credential that Claude Desktop passed, until one of these happens:

* The user archives or deletes the session, or automatic deletion turned on for SSH sessions deletes it. Claude Desktop must be connected to the host in each case.
* Claude Desktop ends the engine to start a fresh one, or after some configuration changes.
* Claude Desktop replaces the host's remote server.
* The host restarts.
* On Linux or macOS, 30 days pass without Claude Desktop connecting to the remote server (Claude Desktop 1.52386.0 or later).
* Someone, such as Ana, ends the engine's process.